**Where does Claude Code save "always allow" approvals given in a worktree?**

*I work in several git worktrees of one repo. If I choose "always allow" in one of them, will I have to approve the same thing again in the next?*

Claude Code 2.1.211 (July 15, 2026) changed this. From that release, "always allow" permission rules were saved at the repository root. As a result, an approval granted while working in a git worktree persists across sessions and across the repository's worktrees. If you approve a command with "always allow" in one worktree today, the rule is still there when you start a new session or move to another worktree of that repository. `claude --version` tells you whether your install includes the change.